Sam juggles several repositories and has a habit from an older setup: before continuing a past Claude Code conversation by its ID, he always changes into the folder where that conversation happened. He wonders whether the detour is still needed.

On Claude Code v2.1.223 or later it isn't. Given `claude --resume <session-id>`, Claude Code looks in the current project first and then goes through every other project on the same machine.

Before v2.1.223 the lookup was narrower: it covered only the current project directory and its git worktrees. On those versions Sam's habit is required, and he has to run the command from the directory the session last worked in. When the lookup finds no matching transcript, Claude Code shows `No conversation found with session ID: <session-id>` and exits with code 1.